**Q: My reading is that `managed-only` in Claude Code's agents-md mod removes my personal instruction file as well as the project's. Do I have that right?**

You do. When the mod's `instructionFiles` option is `managed-only`, its hook on `prompt.context` uses a matcher that fires when a `project`, `local` or `user` instruction file is present. The hook then answers the list without any of those three kinds.

Claude Code gives instruction files five kinds: `managed`, `user`, `project`, `local` and `memory`. Dropping three leaves the organization's managed `CLAUDE.md` and the engine's memory, while the project's checked-in files, its private files and the person's own file are gone from the context. The engine's nested `CLAUDE.md` attachments on `Read` are not an event yet, so they still arrive.